Database administrator Kofi scans every pull request for changes under `migrations/`, because developers on his team use Claude Code and he wants that folder left alone without exception.

Two Claude Code features work together here. The first is a `PreToolUse` hook, a script that Claude Code runs before a tool call; this one exits with code 2 for paths under `migrations/`. Kofi doesn't have to write it himself. He asks Claude:

```text
write a hook that blocks edits to the migrations folder
```

Then he runs `/hooks` to check the result. The second is a deny rule, a permission rule that refuses matching tool calls. It blocks edits made by some shell commands too, and goes in `.claude/settings.json`:

```json
{
  "permissions": {
    "deny": ["Edit(./migrations/**)"]
  }
}
```

The deny rule covers some shell commands, not all of them.